Access Transparency, the record of someone at Anthropic viewing your data, currently has no record for data in customer-owned storage on Claude Platform. An empty result, with no `anthropic_access` events in the Compliance API Activity Feed, therefore says nothing about that data. For an Amazon S3 bucket, AWS CloudTrail in your own AWS account records Anthropic's calls to the bucket.